An unrecognized top-level `type` on an Inference hooks frame (Claude Enterprise only) signals a new event type, which can't simply be skipped, because the request awaits a verdict. The AI security server should reply with HTTP 200 and:

```json
{
  "action": "allow"
}
```

An error status would count as a webhook failure, and sustained failures trip the circuit breaker that stops enforcement. The fallback has a side effect: all files are allowed until file frame rules exist, so add them before an Owner enables **Check files**.